A good critique and an actionable AI description are different artifacts, according to Claude Academy's "AI Fluency for Builders" course. The critique is the design feedback a builder would give a colleague. The actionable description is wording that AI can execute. Because the two are not the same thing, the lesson "Discernment for user experience" tells builders to learn to translate between them.